A `403` error is what an Admin API key receives when it tries to change a Google Cloud project's encryption key or storage bucket controls through the Claude API. The request has to come from an identifiable user or service account instead. That means either an organization-scoped API key whose user or service account holds a role able to update the controls, as `admin`, `owner` and `primary_owner` can, or an OAuth access token with the `org:admin` scope. This requirement applies to the beta Update Google-Managed Project Data Controls endpoint.